Claude Duet's working notes don't appear among the saved memories a person can view in Claude's settings, and the way to remove them is to delete the Claude Duet data. Claude's saved memory itself is visible, in the new memory experience, by visiting Settings > Your Claude and choosing "Open" beside Claude's memory. Accounts with the older Settings layout use Settings > Memory for the same purpose.